**What counts as a "network requirement" for a tunnel?**

*First time deploying one of these. The checklist I was handed for our Claude Enterprise MCP tunnel just says "confirm network requirements." What does that include?*

Three things: hostnames, ports, and forward proxy settings. Anthropic's "Network requirements" reference for Claude Enterprise MCP tunnels lists them, so take the actual values from there.

While you're looking at the network, check two separate limits on the MCP server side. The tunnel stack's proxy connects to MCP servers over IPv4 only. It also connects only to addresses in an allowed range, which by default means the RFC 1918 private ranges. For any other address it logs `IP validation failed`, and you can allow another address range if a server needs one.